`domains.list` in the Python SDK returns a Claude Tag Bundle's domain entries (host allow and block rules) as a paginated list, newest first. Iterating fetches more pages automatically. Entries added in claude.ai appear too, and some can be read-only, which the API can't update or delete. Hosts that credentials allow are left out, so an audit must also read the Bundle's credentials. The Claude Tag API is in beta for Claude Enterprise organizations.

```python
client = anthropic.Anthropic()

domains = client.beta.organization.claude_tag.bundles.domains.list(
    "capp_011CZkZjLP1cWxj5EtMmdgbq"
)

for domain in domains:
    print(domain.id, domain.match.hosts)
```